**Keeping a policy answer from Claude checkable**

Someone deciding on a sponsorship or a logo request may want to verify an answer before acting on it. Verification is easy when the reply points to a document that the reader can open and compare with what Claude said. The way to get that pointer in Slack is to request it in the same message, ending the question with words like `and which doc says so?` after tagging `@Claude`. This habit suits policy and process questions sent to Claude Tag in a channel with a knowledge and docs connection.